The MCP SDK's default request timeout acts as the backstop for a TypeScript SDK worker on a self-hosted sandbox in Claude Managed Agents (beta). When the worker calls a wrapped MCP server, one whose tools it reaches through an MCP client, and you have set no timeout on that client, this default is what ends a hung call. It fires after about a minute, at which point the call becomes an error tool result.